**I turned on eager tool running, so I figured three browser calls in one Claude turn would now fire concurrently. They still queue up. What did I miss?**

You haven't missed a setting. A browser or computer toolset from the Claude Python or TypeScript SDK, both in beta, executes its calls one at a time, and that behavior can't be disabled.

The flag you set does something else. `run_tools_eagerly=True` in Python, or `runToolsEagerly: true` in TypeScript, lets the tool runner start a call before Claude's response has ended. It changes when a call may begin, and calls on the same toolset still go through singly.